**Turning off telemetry or moving the data folder in Claude Science**

Stopping the Claude Science desktop app from sending usage telemetry can't be done from Organization settings, since no such setting exists there. The same computer-level mechanism that disables telemetry also disables error reports and feedback, and it can move the app's local data folder to another location. That mechanism is device configuration. Access to the standalone app ended December 16, 2026, and January 8, 2027 for Enterprise; Claude Science now lives in Claude.